**Flourish Connector tools compared: list and get versus create, duplicate and update**

The Flourish Connector, a Claude marketplace plugin for making charts in a Flourish account, lists ten tools. Every name begins with the prefix `flourish_`, and the names use the British spelling "visualisation". Sorted by the verb in each name, the tools fall into two groups of five.

| List and get tools | Create, duplicate and update tools |
|---|---|
| `flourish_list_templates` | `flourish_create_visualisation` |
| `flourish_list_visualisations` | `flourish_duplicate_visualisation` |
| `flourish_get_template_details` | `flourish_update_visualisation_data_bindings` |
| `flourish_get_visualisation_data` | `flourish_update_visualisation_data` |
| `flourish_get_visualisation_settings` | `flourish_update_visualisation_settings` |

The left column holds two list tools and three get tools. Both tools with templates in their names belong here: `flourish_list_templates` and `flourish_get_template_details`. The other three name visualisations.

The right column holds one create tool, one duplicate tool and three update tools, and all five name a visualisation. The update tools name three different objects: data bindings, data and settings.

Two names pair up across the columns. For data, `flourish_get_visualisation_data` is matched by `flourish_update_visualisation_data`. For settings, `flourish_get_visualisation_settings` is matched by `flourish_update_visualisation_settings`. Data bindings appear in only one name among the ten, `flourish_update_visualisation_data_bindings`, which is a separate tool from `flourish_update_visualisation_data` despite the similar spelling.